A developer for a homeowners' association is building a sidebar next to the embedded monthly meeting. It must show who the viewer is, list everyone present, and reveal moderator buttons only to the person running the call.

The Zoom Meeting SDK Web Component View, which embeds a Zoom meeting in a page, has three user information methods for this. They appear in the Component View skill of the partner-built Zoom plugin in anthropics/knowledge-work-plugins: `client.getCurrentUser()` gets the current user, `client.getParticipantsList()` gets all participants, and `client.isHost()` checks whether the user is host.

```javascript
const currentUser = client.getCurrentUser();
const participants = client.getParticipantsList();
const isHost = client.isHost();
```

The skill's examples call all three without `await`, even though Component View's API style is Promise-based. The `isHost` value suits the moderator buttons because methods such as `muteAllAudio` and `endMeeting` are host only.